**Controlling the built-in browser in Claude Desktop on 3P**

Whether the built-in browser is allowed in Claude Desktop on 3P (third-party deployments) depends on the key `builtinBrowserEnabled`. An administrator who wants to name permitted sites uses `builtinBrowserAllowedDomains`, and one who wants to name blocked sites uses `builtinBrowserBlockedDomains`. The browser's default site policy comes from `builtinBrowserDefaultDomainPolicy`. These four Capabilities keys work with the Admin Console, and they can also come from an MDM profile, the local configuration file or a bootstrap server unless a key's label states an exception.